Anthropic's Claude changelog entry "Higher API rate limits and three simpler usage tiers," dated June 26, 2026, announced two related changes for API accounts. Rate limits on the Claude API were raised, and the set of usage tiers was cut down to three. The entry was filed under the Engineering department and the API account type.